Twelve thousand handwritten accession cards, already transcribed, need to become database rows for a regional museum's online catalog. The developer has three questions: can the bulk job cost less, can request sizes be measured first, and can a curator adding a single object watch the record appear?

Structured outputs on the Claude API make responses follow a schema, set for JSON in `output_config.format`, and they combine with a feature for each question.

Batch processing handles the backlog, running structured outputs at scale with a 50 percent discount. Token counting measures a request, and it does so without compiling the schema, a step that the API performs before Claude runs and that can add latency for a large schema. Streaming serves the curator's screen by delivering the output in pieces. In that streaming path, the code checks the stop reason in the `message_delta` event before saving the record.